Transcripts that persist until someone deletes them are a property of sessions in Claude Managed Agents (beta on the Claude API), since each session is a stateful resource. For a developer checking whether zero data retention (ZDR) covers this product, the answer is that Managed Agents isn't ZDR-eligible, unless it is self-hosted Managed Agents running under Legacy ZDR.